**How closely to check what Claude produces in Slack**

The consequences of a mistake set the level of review. Text that a customer will receive, or work that will alter a system, deserves close reading before anyone acts on it, whereas a quick pass is enough for a summary. If you want to verify how Claude reached an answer, reply in that thread and ask it to show its work. This scaled review is the recommended way to handle results from Claude Tag.